Customer-managed encryption keys (CMEK) leave full control of the key with the organization. Anthropic uses the key to encrypt certain Claude data, such as chats, projects, and files, but the organization that provisioned the key in its AWS KMS, Google Cloud KMS, or Azure Key Vault keeps control over it. CMEK is available as an option to eligible organizations on Claude Enterprise plans and the Claude Platform.